Priya maintains a link between her company's ticketing software and Claude, and a colleague mentions that the rules it follows changed over the summer. She wants to know which version arrived, when, and whether Claude supports it.

The version is MCP 2026-07-28, the fifth spec release of the Model Context Protocol (MCP), the open standard for connecting AI agents to applications. Anthropic announced on July 28, 2026 that it went live that day. The release made three changes: it moved MCP to a stateless core, it hardened authorization, and it graduated official extensions.

On the Claude side, Anthropic said at the time that support was being rolled out across Claude products, so the announcement described a rollout in progress, not a finished one. Anthropic pointed developers to the spec and SDKs as the place to get started.